**Chat SDK × Claude Managed Agents quickstart: where's the auth?**

In `src/bot.ts`, in a function called `getUser`, which is the app's auth boundary. The same file in `managed-agents/chat-sdk` (anthropics/claude-quickstarts) also holds the Chat SDK instance, the web adapter and the message handler. The Chat SDK is Vercel's chat layer, and an adapter connects it to a particular surface; this demo uses the web one. Be aware that the demo `getUser` trusts every caller, which is why the server binds to `127.0.0.1` by default. Replace it with your real session lookup before you set `HOST` to `0.0.0.0`.